**Q: New to Claude Managed Agents here. My Python code ran a custom tool in an async-tools session. How do I hand the output back, and what if the tool blew up or returned nothing?**

Send a `user.custom_tool_result` event whose `custom_tool_use_id` is the ID of the `agent.custom_tool_use` event. The output goes in a text block, with `is_error` set to `False`. If the tool raises, send the failure text with `is_error` set to `True`; the agent reads that text. For empty output, substitute "(no output)".

```python
try:
    text, is_error = run_custom_tool(call) or "(no output)", False  # your code
except Exception as error:
    text, is_error = f"{call.name} failed: {error}", True

client.beta.sessions.events.send(session.id, events=[{
    "type": "user.custom_tool_result",
    "custom_tool_use_id": call.id,
    "content": [{"type": "text", "text": text}],
    "is_error": is_error,
}])
```